**Which tools does the Franklin Templeton Funds and Insights connector expose, and can either of them write or change anything?**

It exposes two tools, and both are read-only, so they retrieve information and do not modify it. The names given on the Claude marketplace listing for Franklin Templeton Funds and Insights are:

```
get_ft_query_funds
get_ft_search_insights
```

Through these two tools, the connector gives access to public Franklin Templeton fund information, fund document links and published investment insights. The listing names no other tools for the connector, and it states that the connector does not execute trades.